An environment key is the credential a self-hosted sandbox worker uses to post custom tool results in Claude Managed Agents (beta). Custom tools are tools your own code runs, and each call is answered with a `user.custom_tool_result` event. Since the environment key authorizes sending that event, there is no need to place your Claude API key on the worker host.